After a storm floods a town near where he grew up, a long-haul truck driver named Ransford wants to help, but he has no particular charity in mind. He only knows the cause he cares about.

The Fundraise Up for Donors plugin accepts either starting point. A user can name a specific organization or simply describe a cause, so Ransford can tell his assistant that he wants to support flood relief. The assistant then works in three steps: it finds the nonprofit among those on the Fundraise Up platform, it lists that nonprofit's active campaigns, and it initiates a donation. The donation goes through the nonprofit's own Fundraise Up checkout.